"Pre-Meeting Settings" is a pattern in the Zoom plugin's zoom-apps-sdk skill: settings are configured in a Zoom App's main client instance and used during the meeting. The meeting instance posts `request-settings` from its `onConnect` listener, the main client instance answers with a `settings` message, and the meeting instance applies the data it receives. The main client's reply comes from its `onMessage` listener:

```javascript
zoomSdk.addEventListener('onMessage', async (event) => {
  const msg = JSON.parse(event.payload);
  if (msg.type === 'request-settings') {
    await zoomSdk.postMessage({
      payload: JSON.stringify({ type: 'settings', data: settings })
    });
  }
});
```